An organization that wants every Claude Code user to have the same HTTP/SSE MCP servers can supply them through managed settings, starting with release 2.1.259. The entries are written in the shape used by `.mcp.json`, but any entry that names a command to run gets skipped. The setting is called `managedMcpServers`.